A request for a Verification Portal link on the Claude API can carry a version header and a workspace ID header, though neither one is required. When calling `POST /v1/user_profiles/{user_profile_id}/action_urls`, known as Create Action URL, a caller may add either of these string headers or leave them out. Their exact names are `anthropic-version`, with a value such as `2026-10-21`, and `anthropic-workspace-id`.